**Is the 256-tool limit on Managed Agents per toolset? I was planning to split my tools over several MCP toolsets to get more room.**

Splitting them won't raise the ceiling. When you create an agent with the Claude API's `POST /v1/agents` endpoint, 256 is the maximum number of tools across all toolsets added together.

The optional `tools` array lists the tool configurations available to the agent, and it accepts three kinds of entry: the built-in agent toolset (`type: "agent_toolset_20260401"`), an MCP toolset, and a custom tool. MCP toolsets also have a linking rule, because each server in `mcp_servers` must be referenced by an `mcp_toolset` in `tools` or it is rejected. The endpoint is in beta, so send `managed-agents-2026-04-01` in the `anthropic-beta` header.